**Using AWS credentials to read a memory version**

An AWS access key ID, secret access key, and session token, plus a region and a workspace ID, are what this request uses to read one recorded change from a memory store:

```bash
curl https://aws-external-anthropic.$AWS_REGION.api.aws/v1/memory_stores/$MEMORY_STORE_ID/memory_versions/$MEMORY_VERSION_ID \
    -H 'anthropic-version: 2026-10-21' \
    -H 'anthropic-beta: agent-memory-2026-07-22' \
    --aws-sigv4 "aws:amz:$AWS_REGION:aws-external-anthropic" \
    --user "$AWS_ACCESS_KEY_ID:$AWS_SECRET_ACCESS_KEY" \
    -H "x-amz-security-token: $AWS_SESSION_TOKEN" \
    -H "anthropic-workspace-id: $ANTHROPIC_AWS_WORKSPACE_ID"
```

The region appears twice, in the hostname and in the signing string. This is the Claude Platform on AWS form of the beta Retrieve a Memory Version call.